**Q: `ResultError` in the Python Agent SDK has several fields that all seem to describe the failure. Which one do I look at first?**

Check them in this order: `data["stop_reason"]`, then `terminal_reason`, then `subtype`. `ResultError` (Python Agent SDK 0.2.140 or later) is raised when a run ends with an error result message, and `data` is that message's raw payload. Starting with `subtype` misleads you, because it reads `"success"` for a failed final request and usually for a declined response. `terminal_reason` doesn't single out a declined response either.

```python
def classify(e: ResultError) -> str:
    if e.data.get("stop_reason") == "refusal":
        return "declined"
    if e.terminal_reason == "api_error":
        return "API error"
    if e.subtype == "error_max_turns":
        return "turn limit"
    return "other"
```